**Q: I'm new to this. I don't want to search by topic, I just want my Zoom recordings and their transcripts. Is there a separate route, and what permissions does it take?**

There is a separate route. The Zoom plugin's zoom-mcp skill calls it recording-oriented retrieval, and it is meant for three cases: the user needs transcript-capable resources, needs recording playback resources, or wants to look up recordings by user or date range.

The permissions are expressed as scopes, and this path requires two of them:

- `cloud_recording:read:list_user_recordings`
- `cloud_recording:read:content`

Once both are granted, the path uses two tools on the Zoom MCP server. `recordings_list` comes first and lists the recordings, and `get_recording_resource` follows to retrieve the resources for the one you want.